**Q: No analytics platform here. Can Claude estimate a stress test from the holdings for my prep doc?**

Not under the `/pre-meeting` skill in Anthropic's Claude for Financial Advisors plugin. Without a connected portfolio analytics platform, Claude is forbidden to work out volatility, stress, scenario or risk-driver figures itself, whether from assumed sensitivities, asset-class rules of thumb or the holdings, and it may not build a substitute table. A figure that another connected system returns itself can be quoted, attributed to that system and paired with its reference. When the analytics are available, they add to the performance and drift figures from the portfolio data system (Orion Connect, Addepar or Envestnet/Tamarac) and never replace them.